**I was looking at the Replit plugin for Claude and figured it just hands back code that I'd still need to host and wire up to a database myself. Have I got that right?**

No, the Claude marketplace listing for Replit describes something more complete. It says that Replit's MCP server, which connects Claude to Replit, is powered by Replit Agent and "transforms prompts into live, deployed apps." The listing names three things those apps come complete with: databases, authentication, and custom domains. By that description, the result of a prompt is a deployed, running application, and Replit Agent is what powers the server that produces it.